If a non-streaming fallback request in Claude Code times out, it can be re-sent, and the number of those re-sends can be limited. The control for that limit came with the September 29, 2026 release, Claude Code 2.1.285, in the form of an environment variable. Its name is `CLAUDE_CODE_NONSTREAMING_TIMEOUT_RETRIES`, and it concerns timed-out non-streaming fallback requests specifically.